Noise marks the boundary between the statuses "can't tell" and "dropped" in a measured latency search on a Claude API workload. A change measured alone is "can't tell" when its quality lies within the noise of the quality bar or its seconds lie within the noise, and it stays in play only where the point estimate is favorable. It is "dropped" when it fails the bar, or the limit on the second wait (the one tracked beside the chosen wait), by more than the noise, or when it made its own target measurably worse.